**Querying consolidated company financials from Claude**

A company that keeps its consolidated financial data in Datarails and wants to query and analyze that data through Claude can find a plugin for the job on Claude's marketplace. The entry is called Datarails FinanceOS, and its address is claude.com/marketplace/plugins/datarails-financeos. Querying and analysis of the company's own consolidated finance data are the two purposes named in the summary line of that marketplace page.